**Authenticating a Managed Agents worker on Claude Platform on AWS**

A process that claims sessions from a self-hosted environment's queue and executes tools locally has to prove its identity. For Claude Managed Agents (beta) on Claude Platform on AWS, that proof comes from AWS, and a Claude Console environment key won't serve. You have two choices for the worker: give it an API key that you generate in the AWS Console, or have it use AWS IAM (SigV4).